Her role is granted and her Google credentials are in place, so a developer at a piano-lesson marketplace assumes she can start sending practice-plan prompts. She wants to know whether anything else stands in the way.

An authorized identity is only part of what Claude Models on Google Cloud (Anthropic managed) requires. This offering is the Claude API run by Anthropic and reached through a Google Cloud project, so several project-level pieces must also exist:

- A Google Cloud project with an active subscription.
- An Anthropic organization for that project whose setup is complete.
- The project ID.
- A workspace ID, which starts with `wrkspc_` and appears in the Claude Console under **Settings > Workspaces**.
- The gcloud CLI, installed for local development.

Since she is working from her own laptop, the gcloud item applies to her along with the other four.